**Three things that end, and the event that says so**

Several kinds of work finish during a Claude Managed Agents (beta) session, and each has its own closing event. Confusing them leads a client to stop listening too early.

The smallest unit is a model inference call. Span events, the observability markers that wrap activity so that time and usage can be tracked, bracket it: `span.model_request_start` comes first and `span.model_request_end` comes on completion. The closing event reports token counts in `model_usage`.

Next is the evaluation of an outcome, which is a goal that the agent works toward and that a client sets with `user.define_outcome`. Evaluation opens with `span.outcome_evaluation_start`, and `span.outcome_evaluation_ongoing` serves as a heartbeat while it continues. `span.outcome_evaluation_end` closes one cycle, which isn't necessarily the last. When its result is `needs_revision`, a further cycle follows. Four results are terminal: `satisfied`, `max_iterations_reached`, `failed` and `interrupted`. A client that treats every end event as final would therefore give up during revision, and one that waits only for `satisfied` would miss three other terminal results.

The third unit is a workflow run, whose events reach the session's stream when the agent has dynamic workflows turned on. Its end is `workflow_run.status_ended`. The event identifies the run with `workflow_run_id` and describes the ending in `result`, where `type` (`Result` and `Type` in C# and Go) tells how the run finished. The arrival of the event alone doesn't show whether the run went well.